About one task in five was solved when each agent turn was limited to 16,384 tokens (19.5% and 21.1% in two runs), compared with 77.4% at 64,000 tokens and 78.2% at 128,000, each of those a single run. Cost per attempt at list prices went from $6 USD at the smallest limit to $19 USD at 64,000. Anthropic scored 133 internal repository tasks per limit in this output-cap benchmark, and the model was Claude Fable 5.2 at `high` effort, its default on the Messages API.